**How can I find out how many web searches a Claude Managed Agents session made, and how long it was really working?**

Both answers are in the session's cumulative `usage` object. Alongside token counts, it contains `server_tool_use`, which gives the web search and web fetch request counts. For working time, read `usage.active_seconds`: the time during which at least one thread was running, with overlap between concurrent threads counted once.

A similarly named field, `stats.active_seconds`, measures something else, because it sums each thread's time. Suppose two threads run over the same 30 seconds. `usage.active_seconds` counts 30 for that stretch, while `stats.active_seconds` counts 60.